**If it's beta, it must be off by default, right?**

*A teammate told me streaming refusals are a beta feature, so I figured our Managed Agents sessions and our Messages API calls won't see them until we ask for them.*

Both halves of that need correcting. A streaming refusal is a response that a safety classifier stops while it streams, and its status depends on which API you call. The Messages API has it as Available. Only Managed Agents has it as Beta.

Status also says nothing about whether it's active: the behavior is always on in both APIs. Your Messages API code should look for `stop_reason` `"refusal"` when a stream ends, and your Managed Agents code should check `stop_reason.type` and `stop_details.type` on `session.status_idle` events.